`skills` is an array in the per-user JSON that a bootstrap endpoint returns to the Claude for Office add-in, listing the skills loaded for that user. Each entry has a `name`, an optional `description` shown in the skill picker, and either `content` or `url`, one or the other. The `content` field holds base64 bytes of a zip (a full skill bundle with `SKILL.md` and assets) or of the raw `SKILL.md` text, and the add-in detects which on decode.

```json
"skills": [
  {
    "name": "compliance-check",
    "content": "IyBDb21wbGlhbmNlIGNoZWNrCgpSZXZpZXcgdGhlIGRvY3VtZW50IGZvci4uLg=="
  }
]
```